**We run Binder Gauntlet on a cluster. How many jobs should I submit at once?**

Up to the number of GPUs you have, or the number your quota allows. According to the Binder Gauntlet step catalogue in Anthropic's anthropics/life-sciences repository, steps are independent on a cluster or on a machine with several GPUs, so several can be started in the background together. Those parallel runs can be different batches of candidates, or different structure predictors working over the same batch. Going past that limit on a cluster gains nothing: the surplus jobs just sit in the queue as `Pending`, and their deadlines keep running down while they wait.